**Q: We paste our entire policy handbook plus per-session data into every request to our Claude support bot. It works, so is there any downside?**

There are three to watch for once the context gets large. Including all of that static and dynamic material in each prompt can drive costs high, slow down responses, and run you into the context window limit.

For a Claude customer support chatbot in this position, consider Retrieval Augmented Generation (RAG). With RAG, the application fetches the information relevant to the customer's current question and sends that, rather than everything Claude might conceivably need. When the problem is a large volume of context, RAG techniques can improve both performance and efficiency.